**Q: I'm scoping the IAM role that will run the Anthropic Terraform provider against Claude Platform on AWS. How narrow should it be, and is there an action that the provider needs for itself?**

A: The provider's documentation says to use an IAM role limited to the workspaces and actions that your configuration needs. On top of those, allow `aws-external-anthropic:ListModels`. The provider needs that action so that it can check `workspace_id`, the `wrkspc_...` ID of the existing workspace that you name in the provider block. This advice applies when the block sets `platform = "aws"`, the value that selects Claude Platform on AWS.